**Q: Someone set up our MCP tunnel in claude.ai a good while back, and its page says "Beta token". Does that matter if all I want is a new certificate authority?**

It matters, because that label marks a research preview tunnel. There are three signs to look for on the tunnel's page in claude.ai: a **Beta** badge, the words **Beta token**, or the absence of a **Connect tokens** section. Any one of them identifies the tunnel as research preview.

Such a tunnel has its own path for upgrading from research preview. Read that upgrade guidance first, before you begin the Claude Enterprise procedure for replacing the tunnel's certificate authority (CA).